**How to check the thinking and effort patch before a tau2-bench sweep**

tau2-bench's command line does not expose thinking or effort settings. The eval-audit-and-sweep skill, from Anthropic's "Picking the Right Model" workshop, therefore patches `src/tau2/agent/llm_agent.py` so that the agent reads two environment variables, `TAU2_AGENT_THINKING` and `TAU2_AGENT_EFFORT`, and merges them into its model calls. These two settings are the "knobs". Before the full sweep, the skill calls for a sanity check that the patch is actually plumbed through.

1. Run 2-3 tasks with the knobs on and with them off.
2. Look at the cost in the terminal's `Agent Performance Metrics` panel, which is the quickest signal.
3. Compare it with the reference figures the skill gives for task 0. With haiku-4-5 and no knobs, the task runs about $0.018. With opus-4-7 using adaptive thinking and high effort, the same task runs about $0.12. According to the skill, anything in between with thinking/effort set means the environment variables didn't reach the call.
4. To read the result from disk instead of the panel, run this one-liner:

```bash
python3 -c "import json,glob; p=sorted(glob.glob('data/simulations/*/results.json'))[-1]; d=json.load(open(p)); s=d['simulations'][0]; out=sum((m.get('usage') or {}).get('completion_tokens',0) for m in s['messages'] if m.get('role')=='assistant'); print('file:',p); print('output_tokens:',out); print('cost:',s['agent_cost'])"
```

It opens the last results file in the sorted glob, totals the completion tokens from the first simulation's assistant messages, and prints the file path, the output tokens and the cost.